# Recipe: Price Out Two Clearing Policies on One Transcript

Use this recipe when choosing between a cautious and an aggressive form of tool result clearing (`clear_tool_uses_20250919`), the Claude API context editing strategy (beta) that removes old tool results from the prompt.

The two policies differ in one option each:

- **Cautious** names `web_search` in `exclude_tools`. Tools on that list never have their tool uses or their results cleared. The list has no default value, so every protected tool must be named.
- **Aggressive** sets `clear_tool_inputs` to `True`. Left at its default of `false`, the strategy clears results only and Claude's original calls remain visible; turned on, it clears the call parameters too.

The token counting endpoint supports context management, so both policies can be previewed with the Python SDK:

```python
import anthropic

client = anthropic.Anthropic()

base = {
    "type": "clear_tool_uses_20250919",
    "trigger": {"type": "input_tokens", "value": 30000},
    "keep": {"type": "tool_uses", "value": 5},
}
policies = {
    "cautious": {**base, "exclude_tools": ["web_search"]},
    "aggressive": {**base, "clear_tool_inputs": True},
}

for name, edit in policies.items():
    response = client.beta.messages.count_tokens(
        model="claude-opus-5-6",
        messages=transcript,  # a saved conversation
        betas=["context-management-2025-06-27"],
        context_management={"edits": [edit]},
    )
    before = response.context_management.original_input_tokens
    print(name, before - response.input_tokens)
```

Every response carries two figures. `input_tokens` is the size of the prompt once the edits are applied, and `context_management.original_input_tokens` is its size before anything was cleared. A response of `{"input_tokens": 25000, "context_management": {"original_input_tokens": 70000}}` therefore means 45,000 tokens saved.

Weigh the printed savings against what each policy leaves in view. Excluded search results stay available to Claude but keep occupying context.